Five tools make up the tool list of one sales plugin in the Claude marketplace on claude.com. The names `list_conversations` and `get_conversation` refer to conversations, while `list_deals` and `get_deal` refer to deals. The tool listed first, `ask_sybill`, contains the name of the plugin that provides all five: Sybill, which is for asking AI about sales calls, deals and pipeline.